Privacy counsel at a software company worries that an AI tool will answer from textbook law and overlook the promises his company has published. The use-case-triage skill in the privacy-legal plugin, from Anthropic's anthropics/claude-for-legal repository, addresses this with a standing instruction. It tells Claude to always read this file before triaging:

```
~/.claude/plugins/config/claude-for-legal/privacy-legal/CLAUDE.md
```

The skill treats three things in that file as authoritative: the PIA (privacy impact assessment) trigger criteria, the regulatory footprint and the privacy policy commitments. Its stated reason is that "Generic privacy law reasoning is not a substitute for what this company has actually committed to." For him, this means the triage is meant to rest on what his configured profile records, which makes keeping that file accurate his part of the work.